**Timeout for tool calls over an MCP tunnel in Claude Enterprise**

*My export tool usually finishes in 200 seconds and sometimes takes 280. Which runs fit?*

The 200-second runs fit and the 280-second runs don't. Through a Claude Enterprise MCP tunnel, a tool call can run for up to 240 seconds, or four minutes. That ceiling comes from the size and timeout limits for connectors.

Staying under 240 seconds doesn't guarantee completion. A call in progress can also fail when the tunnel client's connections close, which is routine, and longer calls face more of that risk. The member or Claude then has to send the call again, so a slow export tool should be safe to call more than once.